**Q: Our eval harness predates the claude-api skill and writes its own directory structure. I take it the hill-climbing report viewer is off the table unless we restructure everything?**

Restructuring isn't necessary. The full viewer, `build-report.mjs`, can render a run directory whose shape differs from the standard `/claude-api hillclimb` layout through a small adapter, typically a few dozen lines written to the report schema. The adapter does three jobs:

1. It assembles `Turn[]`, the transcript turns, from your raw content blocks.
2. It computes `RepResult.perf` from `usage`.
3. It declares your metrics.

You then hand it directly to `render()`. Adapter support belongs to the full viewer only, so this route isn't available with `build-report-lite.mjs`.